**Q: Upstream service uses OAuth 2.0. Does that push me to a remote MCP server?**

Yes, according to Anthropic's `build-mcp-server` skill in the mcp-server-dev plugin. When the service behind a Model Context Protocol (MCP) server uses OAuth 2.0, the skill says you'll need a remote server that supports one of two auth flows, CIMD or DCR, and it marks CIMD as preferred. The details are in the skill's reference file `references/auth.md`. The skill also counts OAuth among the strengths of a remote server, which can handle redirects, DCR and token storage. An upstream service with no auth, or with only an API key, is described as straightforward.